Kofi runs a coding club at a library and is preparing laptops for a session where members will commit work and open pull requests from Claude Code. He needs a list of what each machine must have.

Anthropic's Commit Commands Plugin, which provides `/commit`, `/commit-push-pr` and `/clean_gone`, has two general requirements: Git must be installed and configured, and the project must be a git repository with a remote.

The `/commit-push-pr` command asks for two more things. The GitHub CLI (`gh`) must be installed and authenticated, because the command creates the pull request with `gh pr create`. The repository must also have a remote named `origin`, which is where the branch gets pushed.

On a macOS laptop, Kofi can set up the GitHub CLI like this:

```bash
brew install gh
gh auth login
```